**Troubleshooting: the cluster being retired shares its connect token (Claude Enterprise MCP tunnels)**

**Situation.** Your Claude Enterprise MCP tunnel is served by two installs of the tunnel stack, each on its own cluster or host. You're removing one install and leaving the tunnel and its connectors in place. At the point of revoking tokens, you find that both installs were given the same connect token.

**Why it's a problem.** The remaining install depends on that token too, so it can't be revoked along with the departing install's other credentials.

**What to do now.**

1. Keep the shared connect token for the moment.
2. Ask an Owner to find, by name on the tunnel's page, any setup token that the departing install got, and to revoke it.
3. Complete the remaining removal steps on the departing install: revoke its certificate authority (CA) only if nothing else uses it, then delete its credentials. Revoking a CA makes requests fail immediately on any install that still uses it, until an Owner adds it again or you replace it.
4. After the last step, replace the connect token on the install that stays.

On Helm, this command lists the Secrets. Use the departing install's cluster context, and substitute its install name if that isn't `mcp-tunnel`:

```bash
kubectl -n mcp-tunnel get secrets
```

The connect token is held in `tunnel-connect` and the setup token in `tunnel-setup`. A Secret's name changes when you replace a connect token or your own CA, so check what the list shows.

**Prevention.** Give every install a connect token of its own. An Owner can then revoke one install's token while the other installs stay connected, and a removal needs no replacement step at the end.